A small agency builds FAQ chatbots for gyms and salons, and its quoting spreadsheet prices reused prompt content at one tenth of the normal input rate for any model. Quotes for some models keep coming out higher than the real bills.

The spreadsheet is estimating prompt cache reads, and on Claude Platform their price depends on the model. As a share of the base input price, a read costs:

- 2.5% on Claude Fable 5.2, Claude Mythos 5.2, Claude Fable 5.1, and Claude Mythos 5.1
- 5% on Claude Opus 5.6, Claude Opus 5.5, Claude Sonnet 5.6, and Claude Sonnet 5.5
- 10% on other models

The fix is a rate per model. Claude Fable 5.2 ($8 input) and Claude Opus 5.6 ($4 input) both come to $0.20 per million tokens read, and Claude Sonnet 5.6 ($2 input) comes to $0.10.